Staff at Anthropic do not access the inputs and outputs of an Enterprise Frontier Safeguards customer, and the same holds for staff at the customer's cloud provider. Access to this data is limited to automated safety monitoring, Anthropic's system for finding misuse patterns over many requests. Anthropic lists this commitment among the Enterprise Frontier Safeguards guarantees under the name "No operator human review."